**Hooks still run but allow rules stop: a broken settings file**

If hooks keep working in a running Claude Code session while allow rules from the same file no longer take effect, the file may have picked up a mistake after the session began. Release 2.1.359, dated January 5, 2027, set this behavior. Claude Code began holding on to the last good version of the settings file, hooks included and allow rules excluded, until someone corrects the mistake.